**Up to 24 hours: keeping track of a Claude message batch**

Twenty-four hours is the longest a batch in the Claude Message Batches API can take to process. Over a wait of that length, an application needs a stored reference for checking the batch and reading its results later. The value to save is the batch ID handed back when the batch is created, which the Claude API Rust SDK exposes as `batch.id`.

```rust
let batches = client.messages().batches();
let created = batches.create(requests).await?;
// Save created.id, then later:
let batch = batches.retrieve(&created.id).await?;
```